**Stopping a call that an allow rule permits**

An allow rule in Claude Code pre-approves matching tool calls, yet a hook can still stop one of them. The reason is ordering: the hook's block takes effect before Claude Code evaluates any permission rule, so the allow rule never gets to let the call through. For its block to work this way, the hook's shell command exits with code 2:

```bash
exit 2
```